Background noise, device settings, and speaking style are the things to look at when Claude mishears what you say aloud. Noise is handled by moving somewhere reasonably quiet or by using push-to-talk, the mode where Claude listens while a button is held. On the device, microphone permissions must be enabled for Claude. Speech should be clear and at an ordinary speed. Together these are the fixes for poor voice recognition in Claude's voice mode.